The `eval` variable in the Claude Cookbook recipe "Building evals" (March 3, 2024) is a Python list of dictionaries, each pairing an input for Claude with its golden answer, the reference that the output is compared to. The recipe notes that in practice the data might be a jsonl or csv file instead.

```python
eval = [
    {"animal_statement": "The animal is a human.", "golden_answer": "2"},
    {"animal_statement": "The animal is a snake.", "golden_answer": "0"},
    {
        "animal_statement": "The fox lost a leg, but then magically grew back the leg he lost and a mysterious extra leg on top of that.",
        "golden_answer": "5",
    },
]
```